**When Add custom connector… is missing in Claude Tag**

**Add custom connector…** is the option for entering an MCP server's URL on Claude Tag's custom connector form, after **Credential type** is set to **MCP Connector**. Some admins may not see it. An admin in that position asks an Owner to add the server for the organization. Servers that the organization has added on claude.ai show up in the connector list with a **Custom** badge.